**Browser tool use blocks**

A browser tool use block represents one browser action call in the Claude platform's beta Messages API. It has `type: "tool_use"`, an `id` string matching `^[a-zA-Z0-9_-]+$`, an `input` object, a `name` for the action such as `"scroll"`, and `toolset_name: "browser"`. An optional `caller` states which party invoked the call: the model directly, or a server tool on its behalf. The `id` below is a placeholder.

```json
{
  "type": "tool_use",
  "id": "example_id",
  "name": "scroll",
  "toolset_name": "browser",
  "input": {
    "scroll_direction": "down",
    "target": {"type": "coordinate", "x": 400, "y": 300}
  }
}
```